# Briefing: data and backends behind ACME Travel

**What it is.** ACME Travel is a fictional travel company, built on mock data, in `examples/travel/` of Anthropic's anthropics/commerce-agents repository. Its shopping agent and merchant agent share one catalog of stays, flights and experiences tied to dates.

**Fixtures.** Five JSON files supply the shopper-facing storefront: `catalog.json`, `users.json`, `orders.json`, `policies.json` and `memory-seed.json`. Three supply the merchant portal: `merchant_metrics.json`, `merchant_campaigns.json` and `merchant_messages.json`. The ninth, `merchant_occupancy.json`, serves both sides, as the portal's calendar and as the storefront's remaining-rooms count.

**Storefront backend.** `MockTravel` (`api/mock_travel.py`) implements `StorefrontBackend` over the fixtures. It enforces `travel_date` as availability. Dated results are quotes with a `date_flex` rate strip, plus `free_cancellation_until` for refundable items and `units_left_for_dates` when no more than three rooms remain. The first `add_to_cart` for a stay books the nights planned in the itinerary, the `TripPlan`.

**Merchant backend.** `MockTravelMerchant` (`api/mock_merchant.py`) implements `MerchantBackend` for the stays in the occupancy fixture and is built over the same `MockTravel`. Analysis is off. It has two price operations: `stage_price_update` changes the base rate, meaning the catalog price, and `stage_promotion` changes the nightly rate for a date window by means of a rate override.

**Host and routes.** `api/main.py` hosts the storefront with the itinerary extension. Its memory is an `InMemoryMemoryStore`, and on boot `MemorySeeder` refills it from `data/memory-seed.json`. `api/merchant.py` adds the `/occupancy` read and the `today` block on `/overview`.